**The `slack_workspace` settings level**

`slack_workspace` is the workspace level under `sources` in the `anthropic_beta_claude_tag_slack_channel` resource, which the Anthropic Terraform provider (public beta) uses for a Slack channel set up for Claude Tag. The `sources` attributes record the settings level each value comes from. This level carries `slack_workspace_id`, a read-only String holding the workspace's identifier, which starts with `slws_`.

```text
sources.enabled.slack_workspace.slack_workspace_id
sources.environment_id.slack_workspace.slack_workspace_id
```